Lena's startup does its hosting on Google Cloud. She plans to prove domain ownership to the official MCP Registry (in preview) by serving a file from the website, and she wants the signing key managed in Google Cloud too instead of passed around as a file.

HTTP authentication in `mcp-publisher` supports a Google KMS key. She sets it up with the gcloud CLI: log in, set the default project, create a keyring, and create an Ed25519 signing key.

```bash
gcloud auth login
gcloud config set project "${MY_PROJECT}"
gcloud kms keyrings create "${MY_KEYRING}" --location global
gcloud kms keys create "${MY_KEY_NAME}" --default-algorithm=ec-sign-ed25519 --purpose=asymmetric-signing --keyring="${MY_KEYRING}" --location=global
gcloud auth application-default login
```

The last command enables Application Default Credentials (ADC), which let the publisher tool sign. With this in place, she moves on to `mcp-publisher login http google-kms` to obtain the contents of the `mcp-registry-auth` file.